Leaving the pagination cursor where it is and pausing for a server-supplied number of seconds is the right reaction to one Compliance API error. For example, if `retry-after` holds 30, the client waits 30 seconds and then repeats the request with the cursor unchanged. The error that calls for this behavior is 429 Too Many Requests.